**InvokeModel API: per-message effort opt-in**

The Amazon Bedrock InvokeModel API (`bedrock-runtime`) takes the opt-in for per-message effort in the request body. Per-message effort is the beta that lets a `system` message change Claude's effort level mid-conversation. Add the value to the `anthropic_beta` array in place of a beta header:

```json
"anthropic_beta": ["mid-conversation-output-config-2026-07-01"]
```

The models listed for this API are Claude Fable 5.2, Claude Mythos 5.2, Claude Fable 5.1, Claude Opus 5.6, Claude Opus 5.5 and Claude Sonnet 5.6.